**`workflow_run.status_running` after a budget change**

`workflow_run.status_running` is sent for each dynamic workflow run that the budget paused once you raise or remove the budget of a Claude Managed Agents session (beta). Even a run that had no thread at work gets the event. The session then reports `running` again, unless a call is waiting on your client. Don't count on the budget change to resume a run that your interrupt paused. For such a run, send a `user.message` asking the agent to resume it.